**Pinned proxies in Claude Desktop on 3P**

Most network traffic from Claude Desktop on 3P comes from three components. The app is the desktop window itself. The agent is the Claude Code engine that the app runs for each session. The sandboxed shell is the isolated environment where the agent's commands, such as `curl` or `pip`, execute. By default the proxy choice derives from the operating system's settings. Pinning replaces that choice: an administrator sets a managed configuration key so that the app, the agent and, on macOS and Windows, the sandboxed shell use a specific proxy whatever the device's OS settings say. The feature needs Claude Desktop 1.44121.1 or later. Older releases disregard both pinning keys and continue to follow the OS.

The first key, `egressProxyUrl`, names one proxy by an `http://` or `https://` URL, for example `http://proxy.example.com:8080`. App traffic goes through it. The agent gets the address in `HTTPS_PROXY` and `HTTP_PROXY` for every session on the device, and shell commands get the same variables on macOS and Windows. Loopback hosts and `.local` hosts are exempt and connect directly.

The second key, `egressProxyPacUrl`, holds an `http://` or `https://` URL to a PAC (proxy auto-configuration) script, such as `http://wpad.example.com/proxy.pac`. Each component treats the script differently. The app runs it for each request. The agent never sees per-host answers; it is given the one proxy that the script returns for the inference endpoint. On macOS and Windows, the sandboxed shell receives a copy of the script when the sandbox starts and does its own per-request evaluation.

A configuration may contain both keys. In that case `egressProxyPacUrl` takes effect.